Header limits for a Claude API OpenTelemetry destination govern the request headers configured for its OTLP endpoint, such as the one that carries a credential:

| Limit | Value |
| --- | --- |
| Headers per destination | 20 |
| One header name | 128 bytes |
| One header value | 4,096 bytes |
| All names and values together | 16,384 bytes |

Because the combined size has its own cap, a destination cannot use the maximum value length in all 20 headers.